`client.beta.dreams.archive` in the Python SDK sets `archived_at` on a Claude Managed Agents dream, the research-preview job that curates a memory store:

```python
client.beta.dreams.archive(dream.id)
```

The dream must be in a terminal state, meaning `completed`, `failed` or `canceled`, and its `status` is left unchanged. A `pending` or `running` dream returns 400 and has to be canceled first. Archiving a dream that is already archived is an idempotent no-op.